A gifted Claude plan that is cancelled stays active until the gift's end date, and the account then moves to the Free plan. Resubscribing before that date does not move the date, so the gift still ends when it was due to end. In that case the paid plan that the person had before the gift won't restart.